**Q: The chat messages didn't change at all, only the retrieved docs did. Why did Claude's cache miss on my conversation history?**

Position explains it. Suppose your Messages API request has four cache breakpoints (`cache_control` markers) in the order tools, instructions, RAG documents, conversation. A change at one breakpoint invalidates its own segment and everything after it. The conversation history comes after the documents, so replacing the documents invalidates it too, even though its text is identical. Only the first two segments, tools and instructions, stay reusable.

Swapping documents mid-conversation carries a second risk on models with preserved thinking: a request that edits earlier content can get a 400 error when it sends thinking blocks back. On those models, deliver the new documents in a new message.